**Do all events I send to a Managed Agents session start with a null `processed_at`?**

*I assumed everything I send waits in the queue first, yet my custom tool result came back already timestamped. Bug?*

That's expected, and the assumption needs one adjustment. In Claude Managed Agents (beta), `processed_at` records when an event finished processing, and events you send normally show `null` while they're queued behind earlier ones. Three event types are exceptions:

- `user.define_outcome`
- `user.custom_tool_result`
- `user.tool_result`

These three are processed on receipt, so the echo you get back has `processed_at` filled in already. A `user.message` isn't on that list, so you can see it with an empty timestamp while it waits its turn.